**I got `thread_not_found` from Claude only seconds after the previous response. It can't have expired, so what happened?**

Expiry, 5 minutes after the last request, is just one cause of that error on message threads (beta, Messages API). Another is that the API never stored the previous turn. That can happen when a fallback model wrote it, or when it ended in a tool call cut off by `max_tokens`.

A further possibility is that your new messages add something the stored conversation can't take. The first image in a conversation that had no images is one example. The 404 doesn't tell you which cause applies. Recover by sending the whole conversation from your own copy in a new create request, then continue from that response's `id`.